**Choosing the right fields from a `Projects` result**

One tool in the TypeScript Agent SDK covers getting project information and reading, searching, writing and deleting project docs, and each operation returns a different set of fields. Code finds out which set it received by checking `method`, which matches the method in the input. The possible values are `project_info`, `project_read`, `project_search`, `project_write` and `project_delete`. Whichever operation ran, a `notice` string may accompany the result. The tool is named `Projects`, and the union of these five shapes is `ProjectsOutput`.